**Q: New to this. When Claude searches the web in a streamed response, what order does everything show up in?**

A streamed Claude Messages API response is made of numbered content blocks, and each block event has an `index`. In Anthropic's example, `claude-opus-5-6` is asked about today's weather in New York City with the web search tool enabled, and one response contains this sequence:

- Index 0 is a `text` block with a short lead-in: "I'll check the current weather in New York City for you."
- Index 1 is the `server_tool_use` block, which is the search call.
- Index 2 is the `web_search_tool_result` block, which holds the results.
- Index 3 is a `text` block that begins the answer.

The answer doesn't end at index 3. Further blocks follow, and the last one to close has index 17, so a handler has to cope with many blocks.